A developer at a market research agency is asked how often staff have Claude search the web, and he digs through the nested per-product objects without finding the number. He is looking one level too deep. In the Claude API's List User Activity endpoint (`GET /v1/organizations/analytics/users`, Claude Enterprise plan, API key with the `read:analytics` scope), five counts sit directly on each row of the `data` array, beside objects such as `chat_metrics`:

```json
{
  "claude_apps_tagged_request_count": 0,
  "connector_file_download_count": 0,
  "connector_file_upload_count": 0,
  "distinct_user_count": 0,
  "web_search_count": 0
}
```

The excerpt shows only those fields. His script should read `web_search_count` from the row itself. The two connector file counts, `connector_file_download_count` and `connector_file_upload_count`, are read the same way, as are `claude_apps_tagged_request_count` and `distinct_user_count`.